Hana installed a plugin in Claude Desktop on her Mac that includes automated scripts. After connecting to a Linux web server over SSH, she notices those scripts running on the server, though she never put them there.

The scripts are the plugin's hooks. In an SSH remote session, Claude Desktop copies a plugin's `hooks` directory to the host with the rest of the plugin, including for plugins that users add themselves, and the hooks in that directory then run on the host. This requires Claude Desktop 7.37095.0 or later, with macOS or Linux on both the device and the host. In Claude Desktop 20.3155.0 or later, hooks declared in the plugin's manifest also go to the host and run there.

Hana should read both places before connecting, because these hooks run as the SSH user, outside the sandbox, and nobody is asked first.